Seeing `jwt_issuer_mismatch` after a failed Workload Identity Federation exchange for the Claude API means you should compare two values: the `iss` claim in the Idira Secure Workload Access (SWA) JWT-SVID, which is the workload's SPIFFE identity token, and the `issuer_url` of your federation issuer. Provided that `iss` holds your SWA trust domain's issuer URL, set `issuer_url` to precisely that string. If the URL in `iss` has a trailing slash, keep it.